Omar builds the browser client for a language school. When a student is invited to move from the main class into a separately named session, he wants a prompt on screen showing that name. The Zoom Video SDK for Web raises `subsession-invite-to-join` when the user is invited to join a subsession.

```typescript
client.on('subsession-invite-to-join', (payload: {
  subsessionId: string;
  subsessionName: string;
}) => {});
```

Both fields are strings. Omar puts `subsessionName` in the prompt so that the student sees where the invitation leads, and he keeps `subsessionId` as the identifier of that subsession. The event is documented under Subsession Events in the events reference of the Zoom plugin, a partner-built Claude plugin found in Anthropic's knowledge-work-plugins GitHub repository.